**Three clusters share the connect token that leaked from our Claude Enterprise MCP tunnel. Should we let the old connections finish after revoking, before moving on?**

Don't wait for them. Once the Owner's revoke succeeds, continue straight to checking the tunnel's certificates and tokens, without waiting for the connect token's open connections to end.

Plan for the outage, though. Every cluster or host that uses a revoked connect token disconnects until it gets a new one, so all three clusters are affected. To restore them, the Owner creates a token under **Connect tokens** for each cluster or host that used the leaked one and sends it through your secrets manager, and the engineer deploys each token. If the revoke fails twice, follow the compromised MCP tunnel procedure.